**"Google Cloud" shows up twice in our vendor list. Which one has the January cutoff for Opus 4.5?**

*One entry says Anthropic managed, the other Google managed.*

The Anthropic managed one. Anthropic's notice of November 23, 2026 scheduled Claude Opus 4.5 (`claude-opus-4-5-20251101`) for retirement on January 22, 2027 on the Claude API, on Claude Platform on AWS and on Claude Models on Google Cloud (Anthropic managed). After retirement, requests to the model fail. Claude Models on Google Cloud (Google managed) is partner-operated, as is Amazon Bedrock, and those two pick their own dates, so look up the model in that platform's model table. The notice treated Microsoft Foundry separately: February 22, 2027 for Azure subscriptions that sent the model requests before January 22, 2027, and January 22, 2027 for the rest.